**`input` on a `tool_use` block is a string**

`input` holds the arguments of a tool call in a Compliance API local session transcript (Claude Enterprise sessions run on users' machines). It is a JSON-encoded string, not an object, and sits beside `id`, `name` and `truncated`:

```json
{
  "type": "tool_use",
  "id": "toolu_01AbCdEfGhIjKlMnOpQrSt",
  "name": "Read",
  "input": "{\"file_path\":\"tests/auth_test.py\"}",
  "truncated": false
}
```

When the `tool_use_input_max_bytes` cap cuts the string, what remains is not valid JSON. Parse `input` only from untruncated blocks, or raise the cap and fetch the messages again.